Makebox Ghl is the connector included in MakeBox for GoHighLevel, a Claude marketplace plugin that links the GoHighLevel CRM to Claude. The connector connects to the address mcp.makebox.ai. It ships in the same plugin as a set of skills, among them makebox-ghl and makebox-ghl-api, and the plugin's work with GoHighLevel data goes through MakeBox MCP.